Stargazers using an astronomy club's observing planner see short remarks such as "checking moonrise next" while the agent looks things up. The Ruby backend runs on Claude Sonnet 5 and assumes that a response holds only text and tool calls. Its author wants those remarks to stay visible on Claude Opus 5.6.

Thinking is always on in Claude Opus 5.6, so the backend must handle thinking blocks in every response and budget for their tokens. Thinking counts toward `max_tokens`, and a low limit can cut off a long turn.

To show thinking or the text between tool calls, ask for summaries with the `display` setting, which is `display_` in Ruby and `Display` in C# and Go. These steps apply when migrating from Claude Opus 5, 4.8, 4.7, 4.6, 4.5, or 4.1, or from Claude Sonnet 5.5 or 5.